Answers to interview questions are not the only thing Anthropic collects when a person completes an Anthropic Interviewer research survey on or after September 29, 2026. Alongside the responses come account data linked to the participant, any metadata tied to the survey or study, and details of the participation itself, for example timestamps and session identifiers. Taken together, these four kinds of information go by the name Study Participation Data, and participants can read the Privacy Policy to learn more about their handling.